**Q: Payroll data didn't load today. Is reusing last month's labor number without comment acceptable, or maybe a rough estimate?**

A: Neither is allowed under the report-builder skill in Anthropic's Small Business plugin. When data is missing, the skill tells Claude to mark the figure "n/a" and give the reason:

```
Labor — n/a (QuickBooks payroll accounts unavailable this run)
```

The instruction in the skill's gotchas file is: "Never estimate, never round toward a guess, never carry last period's figure forward silently." The file explains that owners act on reports and forward them, and a reasonable-looking figure with nothing behind it can pass through several hands before it is caught.